Once an organization turns off local Code sessions in the Claude desktop app, its users need an SSH connection that works, and administrators can limit the hosts those users reach. The working connection comes from `sshConfigs`, and the host limit comes from `sshHostAllowlist`. Both are the recommended companions to `disableDesktopLocalSessions`, the managed key (Claude Desktop v1.37937.0 or later) that disables the on-device sessions.